**Q: How many tokens is my prompt? I'm using Python and Claude Sonnet 5.5, and I'd rather get a real count than eyeball it.**

The Anthropic Python SDK has a method for that. Call `client.messages.count_tokens` with the model ID and your message list, then read `input_tokens` from the result. For Claude Sonnet 5.5, the model ID is `claude-sonnet-5-5`:

```python
import anthropic

client = anthropic.Anthropic()

def count_tokens(messages):
    result = client.messages.count_tokens(model="claude-sonnet-5-5", messages=messages)
    return result.input_tokens

print(count_tokens([{"role": "user", "content": "Schedule five talks in five slots."}]))
```

The `messages` argument is a list of messages with `role` and `content`, like the list that you pass to `client.messages.create`. The number in `input_tokens` is the count of input tokens for that list.